# Code review: a YAML deployment file for Claude Opus 5.5

The keys in this file are the team's own names, not Claude API parameters.

```yaml
model_ids:
  claude_api: claude-opus-5-5
  bedrock: anthropic.claude-opus-5-5
  bedrock_runtime: anthropic.claude-opus-5-5
  claude_platform_on_aws: anthropic.claude-opus-5-5
  foundry: claude-opus-5-5
  google_cloud: claude-opus-5-5
thinking_enabled: false
sync_output_limit: 300000
```

**`bedrock_runtime` needs a change.** Amazon Bedrock (bedrock-runtime) identifies the model as `global.anthropic.claude-opus-5-5`. The value without `global.` is right only for the `bedrock` line above it, which is Amazon Bedrock.

**`claude_platform_on_aws` needs a change.** Claude Platform on AWS uses plain `claude-opus-5-5`. Only the two Bedrock options add a prefix.

**`google_cloud` covers two platforms.** Claude Models on Google Cloud comes in a Google managed form and an Anthropic managed form. Both use `claude-opus-5-5`, as do the Claude API and Microsoft Foundry. Splitting the key brings the file to seven entries, one for each platform that offers Claude Opus 5.5.

**Remove `thinking_enabled`.** Claude Opus 5.5 always uses adaptive thinking, in which the model chooses how much to think, and it can't be switched off. A setting for the effort parameter would be the useful replacement, because effort governs thinking depth. Its Claude API default for this model is `medium`.

**`sync_output_limit` holds the wrong figure.** Synchronous Messages API output from Claude Opus 5.5 stops at 128K tokens. The 300k limit applies only on the Message Batches API, and only with the beta header `output-300k-2026-03-24`. Store the batch limit under its own key next to the header name, so that nobody applies it to synchronous calls.